**Q: I keep three Claude Code sessions open on one project. If I set a backdrop with Theme examples in one, am I right that the other two follow, unless I say otherwise?**

Yes, as long as those sessions have no theme choice of their own. They follow at their next turn. Anthropic's Theme examples plugin has four forms:

```
/custom-theme <name>
/custom-theme off
/custom-theme <name> session
/custom-theme off session
```

The first applies a theme to the project and the second clears the project's theme; other open sessions without their own choice pick up either change at their next turn. The two forms ending in `session` touch only the current session, so `/custom-theme off session` leaves the project's theme in place. You can type the name as `/custom-theme list` prints it or as its title, in any case.